Live tool access is what separates the two ways of running Claude with the Zoom Plugin. When Claude relies on the bundled Zoom skills and reference material, the mode is called standalone. Once the Zoom MCP servers listed in `.mcp.json` are also available to Claude, the mode is called supercharged. These two names come from the plugin's CONNECTORS.md in Anthropic's knowledge-work-plugins repository.